Translating a JSON entry like `{ "name": "web_search", "enabled": false }` into Terraform means turning the tool's name into a key. The same happens to the toolset of Claude Managed Agents (beta): its `type` value, `agent_toolset_20260401`, becomes the key that wraps the settings. The result belongs in the `tools` argument of the Terraform provider's `anthropic_beta_agent` resource. This version disables both web tools:

```hcl
tools = [
  {
    agent_toolset_20260401 = {
      configs = [
        { web_fetch = { enabled = false } },
        { web_search = { enabled = false } },
      ]
    }
  },
]
```